`id`, a read-only String on each entry of `items` in the `anthropic_beta_bedrock_memory_stores` data source, is the unique ID of a memory store. Values take the form `memstore_...`. This is the value used to attach the store to a session. The data source is part of the Anthropic Terraform provider, which is in public beta.

```hcl
data "anthropic_beta_bedrock_memory_stores" "example" {}

output "store_ids" {
  value = [for s in data.anthropic_beta_bedrock_memory_stores.example.items : s.id]
}
```